**Q: My plant manager thinks the supplier escape chain in Claude for Manufacturing will get a second vendor qualified faster. Will it?**

It won't. The supplier-escape-to-alternate-source skill in Anthropic's Claude for Manufacturing plugin states that qualifying an alternate supplier takes weeks to months and that nothing in the chain shortens that. The value it claims is in starting early. The skill's reasoning runs like this: if a part has exactly one qualified supplier and that supplier has a quality problem, production stops. Sourcing an alternate is therefore insurance against that stoppage. What your manager can expect is an earlier start on the search after a supplier causes a defect, followed by a qualification period of the same length as before.